**No skills load even though `skills` is `"all"`**

When a Claude Agent SDK session finds no skills despite `skills: "all"`, the configuration may have excluded the places where `SKILL.md` files are discovered. The value `"all"` only lets Claude invoke skills that were discovered, and discovery runs through the `user` and `project` setting sources.

```typescript
// Skills not loaded
const optionsWithoutSkills = {
  settingSources: [],
  skills: "all"
};

// Skills loaded
const optionsWithSkills = {
  settingSources: ["user", "project"],
  skills: "all"
};
```

The option to check is `settingSources` in TypeScript, named `setting_sources` in Python.